Whether a company permits comparative claims (allowed with substantiation, discouraged or never), what evidence it requires before a claim ships, and which claims it has commonly rejected in the past are all company-specific settings. In Anthropic's claude-for-legal repository, they live under the `## Marketing claims` heading of `~/.claude/plugins/config/claude-for-legal/product-legal/CLAUDE.md`. The product-legal plugin's marketing-claims-review skill loads them from that heading as the standards for its review of marketing copy.